**Q: My MCP server declares the Skills Extension, so I have to implement `resources/directory/read` too, don't I?**

You don't. In SEP-2640, the MCP Skills Extension proposal (created 2026-04-23), the two methods every declaring server implements are `skills/list` and `skills/get`. The third method, `resources/directory/read`, is optional. It lists the direct children of a directory resource, such as a skill's `templates` folder, and it sits behind an additional gate: the `directoryRead` capability setting. A server that does not declare `directoryRead` never receives the call. Declare the setting if you want agents to navigate a skill's supporting files by directory. From the client side, seeing the extension declared is not enough for this method, and the client also needs to see `directoryRead`.